`client.Beta.Agents.New()` and the other create methods with restricted retries in the Anthropic Go SDK retry only after a 429 Too Many Requests response or a failure to connect. Every other error goes straight back to the caller, and a response header of `x-should-retry: true` doesn't change that. An error from such a method doesn't prove that nothing was created. Following a server error, or a connection that dropped or timed out once the request was sent, the Claude API might have made the resource. Check whether it exists before calling the method again.